In a language tutoring app, a learner asks a follow-up question and Claude answers as if the lesson had never begun. The developer sends only the newest sentence in each call.

The Claude Messages API is stateless by default, so each request must carry the full conversation history. Continuing means adding two entries to `messages`: an `assistant` message holding the response's `content` array unchanged, then the next `user` message. In the Python SDK:

```python
import anthropic

client = anthropic.Anthropic()
messages = [{"role": "user", "content": "Teach me a Spanish greeting."}]
first = client.messages.create(
    model="claude-opus-5-6", max_tokens=1024, messages=messages
)

messages.append({"role": "assistant", "content": first.content})
messages.append({"role": "user", "content": "How do I reply to it?"})
second = client.messages.create(
    model="claude-opus-5-6", max_tokens=1024, messages=messages
)
```

Sending the array back intact matters especially during tool use. Its `thinking` and `tool_use` blocks must go back exactly as they came.